How do you try again when an automated Claude tool loop ends on output that didn't fit your schema? Build a fresh tool runner, the beta SDK helper that handles the loop, and give it the conversation minus the turn that failed. To know that a retry is needed, read the stop reason of the last message. On models later than Claude 5.5, this rare mismatch appears there as `schema_enforcement_failed`. If you use a JSON output format, be ready for a parse error as the signal instead.